Six hundred tenant maintenance reports pile up every month at a property management company, and its one agent works through them from first to last while staff wait. Work made of many pieces like this is what dynamic workflows in Claude Managed Agents (beta, header `managed-agents-2026-04-01`) are for; reviewing hundreds of documents and cross-checking many sources are typical cases.

The agent writes a workflow, which is a program that runs many agents in phases and combines what they return. Those agents can work at the same time, so the reports can be done sooner than with one agent taking each in turn. The feature is controlled by `workflows` in the agent's `multiagent` block:

```json
{"multiagent": {"type": "multiagent_20261001", "workflows": {"type": "enabled"}}}
```

This type is not available on Amazon Bedrock, where `multiagent` accepts only `coordinator`.